**Q: Capacity planning question. Finished scheduled runs get cleaned up automatically on self-hosted Claude Managed Agents, right? So I only need disk for whatever is running?**

That assumption will leave you short of disk. Each run of a scheduled deployment gets its own new session, and the self-hosted server doesn't archive that session when the run finishes. On Kubernetes, every such session holds on to a 10 GiB volume unless you change `sandbox.workspace.size`.

The total therefore grows with the number of runs. An hourly schedule runs 24 times a day, so at 10 GiB per volume it adds 240 GiB daily, and it keeps doing so until you free the sessions' volumes. Budget for that growth and plan to free volumes regularly.